**Q: Our team already has a Rill project that took months to build. I assumed the Rill plugin for Claude was only for starting new projects from nothing, so it wouldn't help us. Am I wrong?**

That assumption is mistaken. The Rill plugin's listing in the Claude marketplace says an agent using it can build and iterate on Rill projects from scratch or modify existing ones, so an established project is within its stated scope. The listing attributes this to the plugin giving the agent deep knowledge of the resource types in the Rill business intelligence platform: models, metrics views, canvas dashboards, explore dashboards, connectors and themes. For an existing project, that could mean asking for changes to a dashboard or theme that the team already has.